# Transforming a schema and validating a response are separate jobs

Structured outputs make a Claude API response follow a JSON schema, but the API doesn't support every schema constraint. `minimum` is one that it doesn't support. An SDK can do two different things around a request. *Transforming* changes the schema before it is sent. *Validating* checks the response after it returns. A helper may do the first without doing the second.

The Claude TypeScript SDK illustrates the gap. It offers `zodOutputFormat()` for Zod schemas and `jsonSchemaOutputFormat()` for plain JSON schemas. On the way out the two behave alike, because `jsonSchemaOutputFormat()` applies the same transformation as `zodOutputFormat()` unless told otherwise. The opt-out is the second argument:

```typescript
jsonSchemaOutputFormat(schema);                        // transformed, the default
jsonSchemaOutputFormat(schema, { transform: false });  // sent unchanged
```

On the way back they differ. `zodOutputFormat()` validates the response, and `jsonSchemaOutputFormat()` doesn't. Suppose a booking schema gives its seat count a `minimum` of 1. With `jsonSchemaOutputFormat()`, a response that falls below that bound isn't caught by the helper, so any such check belongs in your own code.

In the Claude Go SDK, transformation of a raw schema is something you ask for. A raw schema there is a `map[string]any`, and the SDK transforms it when you pass it through `BetaJSONSchemaOutputFormat()`, which is on the beta API.

| SDK and helper | Transformation | Response validation |
|---|---|---|
| TypeScript `zodOutputFormat()` | Yes | Yes |
| TypeScript `jsonSchemaOutputFormat()` | On by default, off with `{ transform: false }` | No |

A schema sent unchanged has to be clean already: `additionalProperties` set to `false` on every object, and no unsupported features, since those return a 400 error.